**Who vouches for the address in a Claude sign-in**

Three kinds of evidence mark an address as verified in the beta sign-in with Claude feature. One is Google reporting it as verified during a Google sign-in. Another is the address belonging to a verified domain of the organization whose single sign-on the person used. The third is the person signing in with a link or code that Anthropic emailed to that address. In each case, provided the app asked for the `email` scope, the ID token has `true` in `email_verified`.